A self-hosted environment, in the Claude Managed Agents self-hosted sandbox poller demos of Anthropic's claude-quickstarts repository, is a work queue rather than a sandbox template. It is declared in `environments/self-hosted.yaml` with:

```yaml
config: {type: self_hosted}
```

A host process polls this queue using a credential called the environment key. Each session that the process claims then runs in its own short-lived sandbox. All four poller demos (`docker`, `docker-memory`, `archil`, `openshell`) share this shape.